**Designing an implementation during plan mode in Claude Code**

During plan mode in Claude Code, Claude can pass the design of an implementation plan to an agent that works in its own context. That agent has no Edit, Write, or NotebookEdit tool, though Bash and MCP tools are available to it. Its model matches the parent conversation's, and the exception takes two steps: setting `CLAUDE_CODE_SUBAGENT_MODEL` and forcing it onto every subagent. The agent is the built-in Plan subagent.